**`name` and the mounted directory (Update a Memory Store, Claude API beta)**

The `name` parameter of the Claude API's beta Update a Memory Store endpoint affects more than the label of the store. A memory store attached to a session is mounted as a directory that the agent can read and write, and that directory sits under `/mnt/memory/`. After a rename through `POST /v1/memory_stores/{memory_store_id}`, sessions created after the change use the new name for the store's directory.